`JwtSource`, from the py-spiffe library, connects to the SPIRE Agent socket at `SPIFFE_ENDPOINT_SOCKET`. It backs a token provider for the Anthropic Python SDK, meaning the function that supplies a JWT-SVID (signed SPIFFE token) for Claude API Workload Identity Federation. Its `fetch_svid` method takes `audience` as a set of strings, and the result's `token` attribute is the value the provider returns.

```python
from spiffe import JwtSource

jwt_source = JwtSource()


def fetch_jwt_svid() -> str:
    return jwt_source.fetch_svid(audience={"https://api.anthropic.com"}).token
```